**Computing the length of a hold**

A circuit-board design service runs layout checks in the background and blocks for a fixed ten minutes whenever Claude asks to pause, even when Claude asked for thirty seconds.

Async tools on the Claude Messages API include a `wait` tool, and leaving a wait call unanswered is a hold. Anthropic's Python example loop starts the hold limit at 0 seconds. Only when every call in the response is a `wait` does the limit rise to `MAX_WAIT_SECONDS`, which is 600 and is also the value of the tool's `max_wait_seconds`. Each wait call with an integer `timeout_seconds` input can then lower it, never raise it:

```python
MAX_WAIT_SECONDS = 600
wait_tool = {"type": "wait_20261101", "name": "wait", "max_wait_seconds": MAX_WAIT_SECONDS}

limit = 0
if all(call.name == "wait" for call in calls):
    limit = MAX_WAIT_SECONDS
    for call in calls:
        timeout = call.input.get("timeout_seconds")
        if isinstance(timeout, int):
            limit = min(limit, timeout)
```

Here `calls` holds the response's `tool_use` blocks.